**Limiting spend without throwing away the family tree**

Customers of a genealogy service pay a fixed fee for an agent to trace their ancestors through old records. The developer wants a firm limit per customer but worries that hitting it would kill the job and force a restart from nothing if the customer buys more research.

A session budget in Claude Managed Agents suits this case. A session created with a budget pauses instead of overspending. Reaching the cap does not terminate it: the session goes idle, and the `session.status_idle` event carries `stop_reason: budget_reached`. The app can read that stop reason as "paused, awaiting funds" and offer an upgrade. While paused, a `user.message` gets a 400 error. When the customer pays, the app updates the session's budget to a value above the consumed list cost, or removes it with `"budget": null`, and the paused research continues automatically.